**Q: New to C# here. I found `TryPickText(out var textBlock)` in some Claude code and I don't follow it. What's it for?**

That call is how the Anthropic C# SDK gets text out of a content block. The message returned by `client.Messages.Create` keeps Claude's reply in `message.Content`, which is a collection of blocks, so the code visits each block in turn.

`TryPickText` serves as the condition of an `if`. When the block is a text block, the body runs, and `textBlock`, the variable declared by `out var`, gives you the words through its `Text` property. Otherwise the body is skipped.

```csharp
foreach (var block in message.Content)
{
    if (block.TryPickText(out var textBlock))
    {
        Console.WriteLine(textBlock.Text);
    }
}
```

The Claude API quickstart ends its `Program.cs` with this loop, which writes the answer to the console.